**First time writing a manual tool loop with the Claude Messages API in Python. Can I save just Claude's text to the history, then send my tool output?**

Saving only the text would drop the `tool_use` blocks, which are Claude's requests to call your tools. For each turn on which the loop continues (`stop_reason` of `tool_use` or `pause_turn`, or `compaction` if you set `pause_after_compaction`), append the whole `response.content`:

```python
messages.append({"role": "assistant", "content": response.content})
```

After running tools on a `tool_use` turn, send their output back as `tool_result` blocks in a user message. Every `tool_result` has to include the `tool_use_id` that matches the call it answers.